**Q:** Several people are asking me about `TLS certificate changed since you connected` in Claude Code, which wants them to `/login`. Can I tell them to just accept it? We're on Claude for Government.

**A:** Verify the fingerprint first. The message likely means the Claude for Government gateway certificate was renewed, or your TLS inspection now presents a different one. Confirm the new fingerprint with your Anthropic representative, or with the team that runs the inspection, and send it to users. They then run `/login` at the Claude Code prompt, accept it, and sign in again. Claude Code shows the first 16 characters of the SHA-256 fingerprint, which users compare while ignoring colons and letter case. Claude Code is in early access in Claude for Government.